**Using your past work to test Claude**

Reports or emails you have already written can serve as a yardstick for Claude. Collect 5-10 of them from a recurring task, then write prompts aimed at similar results and include the background you would normally have on hand. Set Claude's answers beside your originals and look at key information, tone, style and gaps. What you learn may lead you to reword prompts, supply examples of good work, or mark places where a human must review. This gather, prompt, compare and refine routine is a simple eval, or evaluation, and it takes no elaborate infrastructure.